Prompt engineering and prompt evaluation are the two concepts a developer needs in order to build reliable AI applications with Claude. Prompt engineering supplies techniques for crafting better prompts. Prompt evaluation has a different job: it measures how well those prompts actually work. Writing a good prompt for Claude is only the beginning, so a dependable application draws on both the craft and the measurement.